The `api_key` argument of `Anthropic` in the Claude Python SDK accepts a Developer API key that your code has loaded from a secrets manager:

```python
client = Anthropic(api_key=key_from_your_secrets_manager)
```

A secrets manager is where such a key should be stored, and the key should be rotated on a schedule. Source control, client-side code and prompts are all places where it must never appear, which is why the example passes a variable and not the secret itself.